For a museum's audio-guide pipeline, a Go service asks Claude for exhibit scripts and glues the incoming fragments together with a hand-written buffer before passing them to the narration step. The team would rather hold one proper response object.

The Claude API Go SDK assembles a streamed reply with `message.Accumulate`. First, the code declares an empty `message := anthropic.Message{}`. Inside the `for stream.Next()` loop it passes `stream.Current()` to `message.Accumulate` and checks the error that comes back. After the loop it checks `stream.Err()`.

```go
stream := client.Messages.NewStreaming(ctx, params)
defer stream.Close()
message := anthropic.Message{}
for stream.Next() {
    if err := message.Accumulate(stream.Current()); err != nil { log.Fatal(err) }
}
if err := stream.Err(); err != nil { log.Fatal(err) }
// message.Content now has the complete response
```

Both error checks are part of the pattern. This replaces the buffer, and it is needed because the stream offers no `GetFinalMessage()` method.